A graduate student sent a large group of survey answers to Claude for classification and now wants the individual outputs. He called `client.messages.batches.retrieve(message_batch_id)` in the Anthropic Python SDK, got a `MessageBatch` back, and is unsure where the responses themselves come from.

They come from a different method on the message batches resource. `client.messages.batches.results(message_batch_id)` calls `GET /v1/messages/batches/{message_batch_id}/results` and returns a `JSONLDecoder[MessageBatchIndividualResponse]`. That is a decoder for JSONL (JSON Lines) data whose item type is `MessageBatchIndividualResponse`.

```python
def fetch_outputs(client, message_batch_id):
    results = client.messages.batches.results(message_batch_id)
    return results  # JSONLDecoder[MessageBatchIndividualResponse]
```

The student passes the same batch ID that he used with `retrieve`, on the same `client`, the SDK's client object. His analysis code should be written for a `JSONLDecoder` of individual responses rather than for a `MessageBatch`.